A 600-second token lifetime, the `workspace:developer` OAuth scope and three resource IDs (`fdis_...` for the issuer, `svac_...` for the service account, `wrkspc_...` for the workspace) come together in one object when Okta is connected to the Claude API through Workload Identity Federation:

```json
{
  "name": "okta-pipeline",
  "issuer_id": "fdis_...",
  "match": {
    "subject_prefix": "0oa1b2c3d4e5f6g7h8i9",
    "audience": "https://api.anthropic.com"
  },
  "target": { "type": "service_account", "service_account_id": "svac_..." },
  "workspace_id": "wrkspc_...",
  "oauth_scope": "workspace:developer",
  "token_lifetime_seconds": 600
}
```

The `match` block adds the Okta Client ID and the audience. This object is the federation rule, shown with Anthropic's example values and named `okta-pipeline`.